**Memo to finance: where workflow runs appear in our Claude costs**

Engineering now uses dynamic workflows in Claude Managed Agents, a beta feature. An agent writes a program that coordinates many other agents, and each execution of it is called a workflow run.

**There is no per-run fee.** A run has no price of its own. We pay for the tokens its agents use, at the rates of whichever model each one uses, the same way as for the session's other tokens.

**Runs share the session's budget.** Every model request a run makes counts toward it, and all open runs pause when it is reached. Budget amounts are in cents, so "500" is $5.

**Small overruns are expected.** Each thread (the place where one agent works) completes the model request it had already started. A run with 20 working threads can therefore pass the budget by up to 20 requests.

**How we report one run's usage.** We list the session's threads, passing each response's `next_page` as `page` until it is `null` or missing. We keep threads whose `workflow_run_id` matches the run, skip any with no `usage`, and add up the token counts in `usage`. This works after the run finishes, because archived threads remain listed with status `terminated`.

**A figure to treat with care.** Threads also have a `list_cost`. Adding those up gives a total that omits session runtime, and each figure in it is rounded separately, so it isn't the session's full charge.